# How to use datasource filters in a Glean search

A datasource filter restricts a Glean search to chosen source apps. These steps follow the API reference of the enterprise-search skill from Anthropic's claude-tag-plugins repository.

**1. Pick the names.** Datasource values are lowercase app names. Common ones are `gdrive` for Google Drive, `slack` for Slack, `confluence` and `jira` for the two Atlassian products, `github` for GitHub, `gmail` for Gmail, `salesforce` for Salesforce, `notion` for Notion, `linear` for Linear and `asana` for Asana.

**2. Put them in `requestOptions`.** A body for `POST /rest/api/v1/search` covering two sources looks like this:

```json
{
  "query": "vacation policy",
  "pageSize": 5,
  "requestOptions": {
    "facetBucketSize": 10,
    "datasourcesFilter": ["confluence", "gdrive"]
  }
}
```

**3. If the filtered search comes back with nothing, drop the filter and retry.** The backend may call that source something other than what real Glean calls it. Backends may also expose additional internal datasource names, covering wikis, ticketing or people directories, that the common list does not show.

**4. If the status is `408`, move in the opposite direction.** That status means the search timed out, and the remedy is a retry with a narrower query or with a datasource filter added.

**5. If the status is `429`, slow down.** The caller has been rate limited and should back off and retry once.

A filter is therefore removed when it yields zero results and may be added when a search times out.